`kms:GenerateDataKey` and `kms:Decrypt` on the bucket's key are required, along with `s3:PutObject` on `review-responses/*`, for any of your users who write responses to review cases in a Claude Enterprise Frontier Safeguards (EFS) Amazon S3 bucket. Grant them in the users' own IAM policies. Each response must be written with the bucket's default encryption, because Anthropic cannot read a response that sits under another KMS key.